**Q: Experienced with RDS, new to Claude apps gateway. Is there a knob to stop the gateway failing its health check while Postgres fails over?**

Yes, it is the optional `readiness_grace_seconds` in the `store` block of `gateway.yaml`, the block that tells the gateway where its Postgres database is. With it set, the gateway can continue passing the health check during an Amazon RDS failover. Anthropic's AWS example, a working example and not a supported production deployment, ships the line commented out with a value of `300`, so uncomment it to use it:

```yaml
store:
  postgres_url: ${GATEWAY_POSTGRES_URL}
  readiness_grace_seconds: 300
```

The connection string itself goes in `postgres_url`. ECS resolves it from the environment variable shown, while EKS uses `${file:/secrets/postgres-url}`.